**Commands to disable the Claude Science sandbox on a remote-control machine?**

These don't apply over SSH, and Team or Enterprise Owners can block them. Disconnect with Ctrl+C in the machine's terminal, or for a background connection run:

```bash
~/.local/bin/claude remote-control --only-plugins claude-science --stop
```

Then run:

```bash
~/.local/bin/claude update
~/.local/bin/claude remote-control --only-plugins claude-science --dangerously-skip-sandbox
```

Accept the warning, sign in with the same Claude account, and answer the questions. Start a new chat and connect the machine from **Add compute**. Code can now do anything you can there, including deleting files and sending out passwords and data, and **Auto** mode can run it without asking.

To restore the sandbox, repeat everything without `--dangerously-skip-sandbox`. Code that already started may keep running.